A bootcamp instructor prepares fresh containers for thirty students. Installing a Claude Code plugin hosted on GitHub fails in each one, because the clone goes over SSH and the containers have no GitHub SSH key. Generating and registering thirty keys would take her whole morning.

An environment variable solves it. Claude Code 2.1.141, released May 13, 2026, added `CLAUDE_CODE_PLUGIN_PREFER_HTTPS`, which clones GitHub plugin sources over HTTPS instead of SSH. It was meant for environments without a GitHub SSH key, which describes her containers exactly. She sets `CLAUDE_CODE_PLUGIN_PREFER_HTTPS` in the container environment before the students install plugins. If they also add or update plugin marketplaces, she should use 2.1.144 (May 19, 2026) or later, the version in which marketplace add and update began respecting the variable.